Intuit Developer is a Claude marketplace plugin for setting up Intuit API integrations. Besides its app, sandbox and QuickBooks API tools, its listing includes three tools named for connectivity status, OAuth details and workspace reading:

```
Intuit_developer_connectivity_status
Intuit_developer_oauth_details
Intuit_developer_workspace_read
```

OAuth setup and workspace selection are both steps in the onboarding flow that the plugin guides users through for a first QuickBooks API call.